**Comparison: Conversion and Activation**

Conversion and activation are both percentages of users, but the metrics-review skill in the product-management plugin of Anthropic's knowledge-work-plugins repository defines them differently.

| | Conversion | Activation |
|---|---|---|
| Measures | Percentage of users who move from one stage to the next | Percentage of new users who reach the moment where they first experience the product's core value |
| Typical cases | Visitor to signup, signup to activation, free to paid (trial conversion), trial to paid subscription, monthly to annual plan | Created first project, invited a teammate, completed first workflow, connected an integration |

The two overlap at one point: signup to activation, the move to the key value moment, is itself one of the skill's five common conversion funnels.

Activation needs a definition before it can be measured. The skill's method is to compare retained users with churned users and ask which actions the first group took that the second did not. A suitable event meets two conditions. It is strongly predictive of long-term retention, and a user can achieve it within the first session or first few days.

Once the event is chosen, the skill gives four practices. Activation rate is tracked for each signup cohort. Time to activate is measured, and the skill says faster is "almost always better." Onboarding flows are built to lead users to the activation moment. Activation flows are A/B tested, with the impact measured on retention and not only on activation rate.